**Q: My TypeScript Agent SDK app checks the assistant message for `'overloaded'` to catch 529s, yet a turn died on a 529 and my check never fired. Bug?**

No, that check looks in the wrong place. The `SDKAssistantMessageError` value `'overloaded'` appears on `api_retry` events, when the API returns a 529 because the server is at capacity. When an HTTP 529 ends the turn, the `error` field of the `SDKAssistantMessage` carries `'server_error'` instead.

So read `'overloaded'` from `api_retry` events, and expect `'server_error'` on the assistant message for a turn that a 529 ended. Quota problems get a separate value: a 429 against your quota is reported as `'rate_limit'`.